**Who owns the AI Fluency pK-12 Train the Trainer materials, and what license are they under? I figured they were Anthropic's alone.**

The copyright is shared between two organizations. The materials for the AI Fluency for pK-12 Train the Trainer course on Claude Academy are copyright 2026 Anthropic and the American Federation of Teachers. They are released under the CC BY-NC-SA 4.0 license. If you need to note ownership and licensing on copies of the deck, the facilitator guide or the learner workbook, name both Anthropic and the American Federation of Teachers, give the year 2026, and cite CC BY-NC-SA 4.0.